**Plate readers and ELISA compared in the instrument-data-to-allotrope skill**

The instrument-data-to-allotrope skill, from the Bio-Research plugin in Anthropic's knowledge-work-plugins repository, converts instrument files to Allotrope format. It treats plate readers and ELISA/immunoassay as separate categories of native parser, meaning a parser built into the allotropy library and named by a Vendor enum value. The two lists overlap.

*Shared entries.* Molecular Devices SoftMax Pro (`MOLDEV_SOFTMAX_PRO`, .txt) and BMG MARS (`BMG_MARS`, .csv and .txt) appear in both categories with the same enum and file types. The plate reader list labels the second one BMG MARS (CLARIOstar).

*Plate readers only.* This category covers multi-mode, absorbance and fluorescence readers and has nine entries in all. The seven not shared are PerkinElmer EnVision (`PERKIN_ELMER_ENVISION`, .csv), Agilent Gen5 (BioTek) (`AGILENT_GEN5`, .xlsx), Agilent Gen5 Image (`AGILENT_GEN5_IMAGE`, .xlsx), BMG LabTech Smart Control (`BMG_LABTECH_SMART_CONTROL`, .csv), Thermo SkanIt (`THERMO_SKANIT`, .xlsx), Revvity Kaleido (`REVVITY_KALEIDO`, .csv) and Tecan Magellan (`TECAN_MAGELLAN`, .xlsx).

*ELISA/immunoassay only.* Of four entries, two are unique to this category, both from MSD: Discovery Workbench (`MSD_WORKBENCH`, .txt) and Methodical Mind (`METHODICAL_MIND`, .xlsx).

*Detection.* When the skill attempts to identify an instrument type from file contents, the two categories have different patterns. The general plate reader pattern concerns layout: well identifiers in the A1-H12 pattern, columns named "Plate", "Well" and "Sample", and a block-based structure with metadata headers. The ELISA pattern concerns assay content: standard curve data with concentrations, OD/absorbance readings, and classification of entries as sample, blank or standard.